A line reading `# … (earlier output truncated)` in the external editor buffer opened by `Ctrl+G` means Claude Code has shortened the copy of Claude's previous response shown there. Only the final 50 lines of that response are retained, so the beginning of a longer reply is what gets dropped. The response appears in the buffer in the first place because the global config key `externalEditorContext` is on.